**`claude-opus-5` as the pinned model in the support-desk as-tool run**

`claude-opus-5` was the one model used for every variant in the as-tool example run of the single-agent-loop-kit's support-desk example. A variant is a named version of the app that the eval scores. The model name came from `KIT_MODEL` and was also the model the earlier probe ran on. The `baseline` variant was measured on 2026-10-09 at commit 0610370 and finished with 0 harness errors, using this command:

```
python3 evals/run_eval.py --variant baseline --reps 2
```